**Q: I'm new to administering the Claude Office add-in. How do I turn off particular features for everybody, and which ones can I turn off?**

Use the `disabled_features` key in the add-in's manifest. It holds a comma-separated list of feature slugs, short identifiers in `<domain>.<action>` form, for the features you want locked for users:

```bash
disabled_features='skills.authoring'
```

Seven slugs are currently enforced: `skills.authoring`, `thumbs`, `addin.access`, `file.upload`, `web_search`, `permission_mode.accept_all_edits` and `permission_mode.dangerously_always_allow`. The add-in ignores any slug it doesn't recognize, which keeps the setting forward-compatible. It also means that a misspelled slug locks nothing, so copy the names exactly.